A game studio switched off one of its API keys while a seasonal event was on hold. The event is returning, and Keiko, the backend lead, needs to find that key among the studio's others and get it working again from a script.

Three endpoints in the Claude API's beta Organization API are relevant:

```
GET  /v1/organizations/api_keys
POST /v1/organizations/api_keys/{api_key_id}
POST /v1/organizations/api_keys/{api_key_id}/enable
```

The first is List API Keys, the second is Update API Key, and the third is Enable API Key, which turns a disabled API key back on. Keiko calls the list endpoint to locate the key, then puts its ID in place of `{api_key_id}` and sends a POST to the path ending in `/enable`. The update endpoint uses the same path without that suffix.